**What Claude Code's retries, stall detection and usage display depend on**

Noticing a stalled stream, choosing whether and when to try a request again, and showing usage limits all rely on what comes back to Claude Code through a gateway. Capability-rejection recovery also depends on the response: it matches the upstream's error wording, so a gateway should leave error response bodies unmodified. The response headers behind the first three behaviors are `content-type`, `retry-after`, `x-should-retry` and the `anthropic-ratelimit-unified-*` family.